A Zoom App's domain allowlist, the set of domains from which the Zoom client will load URLs, has four kinds of required entries. The first is the app's own domain, such as `yourdomain.com`. The second is `appssdk.zoom.us`, needed if the CDN is used. Any CDN domains that serve fonts, CSS or images come next, followed by any API domains that the frontend calls directly. These requirements appear in the architecture guide of the Zoom plugin's zoom-apps-sdk skill.